**Claude Code refuses to disable a synced plugin**

*Q: I'm new to Claude Code, and a plugin arrived from my company's claude.ai account. I tried switching it off and got an error. Did that change anything?*

Nothing changed. When your organization marks a plugin synced from claude.ai as required, Claude Code won't turn it off, whether you run `claude plugin disable` or use the **Installed** tab in `/plugin`. You get this message:

```text
Plugin "<name>@synced" is required by your organization and can't be disabled here. Contact your admin to change it.
```

Claude Code saves nothing, and the plugin remains enabled. The same refusal covers dependencies: if you try to disable a plugin that a required plugin depends on, the message names the required plugin that needs it. An Owner of your claude.ai organization can change the required status.